LIMITED DATA is the flag placed on a clinic's practice profile, its configuration file, when fewer than 10 materials were shared during setup of the legal-clinic plugin in Anthropic's claude-for-legal repository. When the flag is set, the cold-start-interview skill has Claude tell the professor that downstream skills will be generic until more materials are added. Claude also names the specific biggest gap, such as a missing handbook leaving `/ramp` with commands only, and the biggest easy win, such as uploading two or three recently filed motions so `/draft` gets sharper on the clinic's formatting conventions.